**Also include the organization’s marketplaces: selected**

**Also include the organization’s marketplaces** is a checkbox in a permission policy, the per-group settings of the Enterprise Admin Console for Claude Desktop 3P. Click **Edit** next to **Plugin marketplaces** in the policy to give the group its own marketplaces, either in addition to the organization-wide list or instead of it. With the checkbox selected, the group gets both lists, and a marketplace added organization-wide later reaches the group too. A newly created list in a policy is empty, with the checkbox selected.